**The `/hooks` menu shows a notice and `/goal` is unavailable**

If the `/hooks` menu in Claude Code presents a notice where your hooks would normally be listed, hooks have been disabled, which is what the `disableAllHooks` setting does. The same state makes the `/goal` command unusable, since it relies on hooks. A second situation also stops `/goal`: the organization's managed settings have `allowManagedHooksOnly` set, limiting hooks to those the organization deploys. Check both keys when `/goal` won't run.